Subagent hooks are hooks written in the YAML frontmatter of a Claude Code subagent. Claude Code runs them only while that subagent is running and removes them as soon as it finishes. One event gets special treatment: a `Stop` hook defined in subagent frontmatter is converted to `SubagentStop`, which is the event Claude Code fires when a subagent completes.